**Staging a Claude Desktop deployment for Claude for Government**

An agency's IT team may want users working in Claude Desktop before every device is prepared for all of the app's features. A staged rollout is supported for Claude for Government deployments, including those moving from Claude for Government Web. Users can begin with Chat, and at a later point the agency turns on the feature it held back, Cowork.